**A two-line reply with a large `output_tokens` count**

*Hi! Probably a silly one. Claude answered me in two short lines, yet `usage.output_tokens` is far bigger than that. Is the Claude API miscounting?*

The count is correct. When thinking is on, `usage.output_tokens` is the billed number for the response, and it covers the full thinking Claude did before replying. That is why it doesn't line up with the text you can read.

A second contributor is progress updates. They count toward `output_tokens` at their full length, but they are not part of `usage.output_tokens_details.thinking_tokens`, the field that reports the thinking share. So even after you subtract `thinking_tokens`, the remainder can include progress updates along with the answer.